Halfway through refactoring a game's inventory system, Leo swaps to another model in Claude Code to get a second opinion. Nothing in the conversation changed, yet the reply takes noticeably longer and costs more.

This is a prompt cache miss. Prompt caching lets the API reuse content it has already processed, but each model has its own cache. After a switch with `/model`, the entire request is recomputed even when the content is identical, so the next request reads the whole history with no cache hits.

```
/model
```

The penalty is a one-time slow turn, after which the new content is cached. When `/model` is run at the terminal, Claude Code asks for confirmation only while the cache is still warm and the new model didn't produce the last response. Leo gets a better hit rate by choosing his model at the top of the session.